An incident responder opens a batch of Claude Code events and wants to know who was behind each one. Some records show an email address, while others show only opaque identifiers, and he wonders whether the export is broken.

The difference comes from how each session authenticated. The standard attributes on each Claude Code OpenTelemetry event include `user.id` and the per-session `session.id`. Four more identity attributes are conditional: `user.email`, `user.account_uuid`, `user.account_id`, and `organization.id`. They appear when the user is signed in with a Claude account or, in a cloud session, when that session's own credentials carry them.

Records without an email therefore may not indicate a fault; they can come from sessions that meet neither condition. He can use `user.email` or `user.account_uuid` where they exist and use `session.id` to gather all events from one session.